The Unreal Meeting SDK versioning reference of the partner-built Zoom plugin for Claude carries a warning about the documentation for the wrapper, the Unreal package of the Zoom Meeting SDK. According to the reference, the wrapper docs refer to base behavior from the Windows SDK for methods that are unchanged. It therefore says to "verify assumptions per wrapper release". The warning is listed under "Contradiction/Drift Notes" in the file, which is in anthropics/knowledge-work-plugins.